Interactive content is a second kind of non-text output that Claude can display in web search results, in addition to images. It appears in Claude chats that use web search, the feature that looks up current information on the internet with supported models such as Opus 5.5, Sonnet 5 and Haiku 4.5. The Claude Help Center article "Visual and interactive content" gives more detailed information about it.